Wei publishes plugins for a manufacturer's planners from the company's bootstrap server and wants to decide, in the catalog file itself, which ones install without being asked for. Claude Desktop on 3P offers per-plugin auto-install from a trusted origin: the origin of the inference gateway or bootstrap server.

First, Wei leaves the configuration entry at `"available"`:

```json
{
  "source": "url",
  "url": "https://bootstrap.acme.example.com/claude/marketplace.json",
  "credentialKind": "inferenceCredential",
  "installationPreference": "available"
}
```

Second, in `marketplace.json` he sets `installationPreference` beside the plugin's `name` to `"auto_install"` or `"required"`, and gives the plugin's archive a `sha256`.

The entry's value matters. If it is `"auto_install"` or `"required"`, it applies to every plugin instead. If it is `"by_plugin"` (Claude Desktop 20.3155.0 or later), a level that the entry sets for a plugin replaces the one in `marketplace.json`.